The Claude for commerce shopping agent takes a purchase as far as a filled cart and then hands off, without placing the order. Its checkout step stages a summary, and the customer confirms that summary in the business's app. For a store with a hosted checkout, the back end returns the checkout URL and the host renders it, so the address never passes through the model. The agent is the customer-facing half of an open-source blueprint for commerce agents on Claude.